An on-demand runner in a Claude Code self-hosted environment must not be restarted after it exits. Its work order is single-use, so the usual advice to restart a runner on every exit does not apply to it. Self-hosted environments, in public beta on Team and Enterprise plans, run Claude Code cloud sessions on runners that you deploy inside your own network. The restart guidance for normal exits and lost contact covers the other runners in such a fleet.